**I expected two different answers from my Claude API latency search, and the report lists one configuration. What should it say in that case?**

It should state that one configuration is both results. A measured latency search picks the fastest eligible configuration (model, effort and thinking settings plus switched-on changes) twice: once among those costing no more per task than your current setup, and once among all eligible ones. The picks can coincide, and they always do when the cost limit per task is no higher than today's cost.

Two more items belong in the report. Each result lists its tied set, the configurations that came out tied with it. If you gave a latency target, the report also says whether each result meets it.